Tenable Hexa AI, which is powered by Claude, enables an autonomous fleet of AI agents to run on a scheduled cadence. On that schedule the agents automatically take care of daily vulnerability triaging, health checks and routine tasks. Its Claude Marketplace listing says this work happens "without human delay". Hexa AI is the agentic AI engine of the Tenable One Exposure Management Platform.